**One call wants text, the other wants a closer look**

When writing handlers for Claude's computer use toolset (`computer_toolset_20260801`), expect one call with nothing in its input and another with four numbers. The empty `{}` call asks where the pointer is; reply with a short string like `X=512, Y=384`, measured in the pixels of your screenshots. A call carrying `{"region": [100, 200, 400, 350]}` asks for that rectangle at full resolution, returned as an image. These two members are `cursor_position` and `zoom`, respectively.